A controller wants a supplier's bill linked to the crypto transfer that paid it, and then wants the result to appear in NetSuite. The TRES Finance plugin's `tres-invoice-bill-matching` skill treats these as two writes.

The TRES `matchApAr` mutation matches a sub-transaction with an invoice or bill. Its `entityType` must be lowercase, `"invoice"` or `"bill"`:

```graphql
mutation Match($entityType: String!, $matches: [SubTxMatchInput]!) {
  matchApAr(entityType: $entityType, matches: $matches) {
    results { subTxId entityId depositAccountId }
  }
}
```

The `syncSpecificTransactions` mutation then syncs transactions to the connected ERP:

```graphql
mutation Sync($txIds: [String]!, $entityType: String!) {
  syncSpecificTransactions(transactionIds: $txIds, entitySourceType: $entityType) { status }
}
```

The controller approves each one separately. The skill tells Claude never to sync without an explicit yes at that point, even if the opening request asked for it, because the sync is visible in the ERP and harder to undo than the match.